**Q: My tests just started throwing an error. Do I tell Claude Code "fix it", or is there a better way?**

The Claude Code bug-fixing workflow splits the job into three steps, so you see the options before a fix is applied. Begin by sharing the error:

```text
I'm seeing an error when I run npm test
```

Next, ask for fix recommendations:

```text
suggest a few ways to fix the @ts-ignore in user.ts
```

Finally, have Claude apply the fix you chose:

```text
update user.ts to add the null check you suggested
```

The command `npm test` and the file `user.ts` are examples, so substitute your own. When you share the error, it helps to mention any steps that reproduce it.